**Smallest Bedrock config for self-hosted Claude Managed Agents? And which AWS identity ends up signing?**

Put this in the server's settings file:

```yaml
inference:
  provider: bedrock
  region: us-east-1
```

No credential appears in that block. To sign its calls to Amazon Bedrock, the server takes whatever the AWS SDK's default credential chain locates on the host. In a deployed environment, that can be a task role or a pod identity. On a workstation, it can be `AWS_PROFILE` or `AWS_ACCESS_KEY_ID`.

The identity that the chain finds is the one that needs the Bedrock permissions, and the models you use have to be enabled in the account. Restart your servers after the change; a Claude API key isn't needed under `bedrock`.